**Q: Oops, I left our vendor's docs site out of the allowed domains, and the session already has a lot of progress. Do I have to start over?**

You can keep the session. Domain filters in Claude Managed Agents (beta) are per-tool web settings, so they live within `agent.tools`, which is updatable mid-session. Change `allowed_domains` there; `blocked_domains` can be changed the same way. The new list applies for the rest of that session.

The session has to be `idle` with no open workflow run when you send the update. Because a `tools` update replaces the whole array, `GET` the session first, edit the filter, and `POST` the full array back. The underlying agent doesn't receive the change, so its own filter will still lack that site.